**Q: Shopify's inventory report and its sales report give me wildly different units sold. What would Anthropic's Small Business plugin have a skill do with that?**

The plugin's "Absent is not zero" file says one count disagreeing with another "is a finding, not a rounding error." When two endpoints describe the same thing and differ by an order of magnitude, one of them is measuring something else, so the skill should state which it used and why rather than picking silently. The file's sample wording covers this case: "Shopify's inventory report shows far fewer units sold than its sales report, so tracking looks switched off on most variants. I used the sales figures for velocity and the inventory figures only for stock on hand."